GetMemory (SDK: `retrieve`) reads one memory, a text document in a Claude Managed Agents (beta) memory store, and it defaults to `view="full"`. The `view` setting controls whether `content` is populated in the response. Memory list endpoints accept it as well, with the two values `"basic"` and `"full"`. The single-memory read is addressed by the store ID and the `mem_...` ID:

```http
GET /v1/memory_stores/{memory_store_id}/memories/{memory_id}
anthropic-beta: agent-memory-2026-07-22
```